**Q: I'm new to Anthropic's enterprise-search plugin. What is Claude supposed to say when my search comes up completely empty?**

A: The plugin's search skill tells Claude to repeat your query, list the sources it searched, and offer three suggestions: broader terms, a different time range, or checking whether the relevant source is connected. A source here means a connected tool such as chat, email or cloud storage. The skill's template, with bracketed parts that Claude fills in, reads:

```
I couldn't find anything matching "[query]" across [list of sources searched].

Try:
- Broader terms (e.g., "database" instead of "PostgreSQL migration")
- Different time range (currently searching [time range])
- Checking if the relevant source is connected (currently searching: [sources])
```